**Longer caching for a Bedrock agent (TypeScript)**

On Amazon Bedrock, a Claude Agent SDK agent's own turns are cached for 5 minutes by default. Extending that to an hour, at a higher cache write rate, takes two environment variables in the options passed to `query()`. Make sure AWS credentials for Bedrock work first, because the query will fail otherwise. The variables are `CLAUDE_CODE_USE_BEDROCK` and `ENABLE_PROMPT_CACHING_1H`:

```typescript
import { query } from "@anthropic-ai/claude-agent-sdk";

const options = {
  env: {
    ...process.env,
    CLAUDE_CODE_USE_BEDROCK: "1",
    ENABLE_PROMPT_CACHING_1H: "1",
  },
};

for await (const message of query({ prompt: "Summarize this project", options })) {
  console.log(message);
}
```